**An environment definition, annotated key by key**

The Python SDK call below creates a cloud environment for Claude Managed Agents, which is in beta on the Claude API, Claude Platform on AWS and Claude Models on Google Cloud (Anthropic managed). An environment defines the sandbox where the agent runs.

```python
environment = client.beta.environments.create(
    name="report-builder",
    config={
        "type": "cloud",
        "networking": {
            "type": "limited",
            "allowed_hosts": ["api.example.com"],
            "allow_package_managers": True,
        },
    },
)
```

`"type": "cloud"` selects a cloud sandbox. Common language runtimes, databases and command-line tools come preinstalled in it.

`"type": "limited"` is the networking mode that reduces risk by restricting the sandbox to permitted hosts. Its alternative, `unrestricted`, belongs only to agents whose destinations cannot be listed ahead of time.

`allowed_hosts` opens `api.example.com`. The list governs the `web_search` and `web_fetch` tools too, so a site the agent must search or fetch has to be covered by it, and each such addition is reachable from sandbox code as well.

`allow_package_managers` adds the public package registries and code hosts, for an agent that installs packages. Access is granted by host, so uploads to most of these hosts are possible too.

One host is absent: `api.anthropic.com`. Code in a `limited` sandbox can call the Claude API only if `allowed_hosts` lets it reach that host. Reachability does not guarantee success, because the API rejects some of these calls according to what the call does and which organization owns its key. It rejects fewer of them before December 14, 2026. Whatever the networking mode, do not hand the agent a Claude API key or access token, and storing one in a vault is no exception.